**Writing a "Progress:" checklist in an Agent Skill**

A "Progress:" checklist is a set of markdown checkboxes in an Agent Skill's instructions that lists each workflow step along with the script to run or the file to edit. The form processing example below moves from analysis through mapping, validation and filling to final verification:

```markdown
## Form processing workflow

Progress:
- [ ] Step 1: Analyze the form (run `scripts/analyze_form.py`)
- [ ] Step 2: Create field mapping (edit `fields.json`)
- [ ] Step 3: Validate mapping (run `scripts/validate_fields.py`)
- [ ] Step 4: Fill the form (run `scripts/fill_form.py`)
- [ ] Step 5: Verify output (run `scripts/verify_output.py`)
```